**I know that a `server_tool_use` block without a result means the tool hasn't started. Same with programmatic tool calling?**

Not there. In an ordinary mixed turn on the Claude API, an unresolved `server_tool_use` block beside a client `tool_use` block marks a deferred server tool. With programmatic tool calling, the client call comes from code running in the `code_execution` tool rather than from Claude directly. That code has already begun and is paused until your `tool_result` blocks arrive.

The `caller` field on the client `tool_use` block names the `code_execution` block that made the call. Sending the results resumes that execution instead of starting a deferred tool; pass back the `id` from the response's `container` field as well.